Keeping a Claude Sonnet 5.6 conversation alive after its history was edited takes one beta header and one setting. Without them, a thinking block sent back after such an edit returns a 400 error by default. Send the `thinking-binding-controls-2026-08-01` beta header, and for the rest of the conversation tell the API to drop the failing blocks:

```json
{
  "model": "claude-sonnet-5-6",
  "max_tokens": 16000,
  "thinking": {
    "type": "adaptive",
    "block_binding": { "prefix_mismatch_behavior": "drop_block" }
  },
  "messages": [{ "role": "user", "content": "..." }]
}
```

The field is `prefixMismatchBehavior` in Java and PHP and `PrefixMismatchBehavior` in C# and Go. Dropped blocks can raise output tokens, so use this only as a stopgap.